**Why `model` or `product` is null in a usage row**

A row in the Claude API's legacy Claude Enterprise token usage report shows a value like `claude-opus-5-5`, `chat`, `fast`, `global`, `0-200k` or `dm` only if the request grouped by the matching dimension. The nine dimension fields on rows from `GET /v1/organizations/analytics/usage_report` are `model`, `product`, `speed`, `inference_geo`, `context_window`, `claude_tag_category`, `claude_tag_user_id`, `rbac_group_id` and `slack_channel_id`. Grouping does not guarantee a value, since unattributed usage can remain null. The parameter that switches a field on is `group_by[]`. The key needs `read:analytics`, and new integrations belong on `GET /v1/organizations/analytics/usage`.